# Self-check: five questions on customer-owned storage

The questions cover External Storage, the Admin API's customer-owned storage for Enterprise Frontier Safeguards (EFS, in beta).

**1. All setup requests fail before any bucket check runs. What are the three causes to test?**
The organization lacks EFS access, the request leaves out the beta header, or the access token in use lacks the `org:admin` scope.

**2. Approval for a workspace came through a moment ago, yet attach still returns `grant_required`. What next?**
Send the request again, because a new approval can take a short while to reach the API. Contact the Anthropic account team if it keeps happening.

**3. What do you verify before asking the account team to approve a workspace?**
That an Organization Admin has accepted the EFS and Enterprise Data Controls terms. After the workspace is approved, resend the request.

**4. Activating an Amazon S3 bucket fails with `already_registered`, and another Anthropic organization has used the AWS account. Must you move accounts?**
No. Confirm that you deployed Anthropic's setup file for this bucket, then activate again. If the check still fails, register a bucket under a new name with its own key and roles. Go straight to the new bucket when no other organization has used the account. Tell the account team if the new bucket fails in the same way.

**5. Does CloudTrail Event history show which S3 objects Anthropic read?**
No. In `us-east-2`, **Event history** shows each time Anthropic assumed one of your roles, for 90 days with no setup, one region at a time. Each record has a source identity naming the kind of work, and later calls in the session carry it. Object reads, writes and deletes are data events, recorded only if you turn on data event logging for the bucket, which AWS charges for.